# Progress notes in Claude Sonnet 5.5 responses

An agentic turn on the Claude API is a stretch of work in which the model calls tools many times before it gives a final answer. Claude Sonnet 5.5 narrates this work. Between tool calls it writes notes for the user that cover what it just found and what it plans to do next.

The length of a note decides which content block carries it. A remark of a sentence or two remains an ordinary `text` block. Anything longer is returned as a progress-update `thinking` block.

That split affects what users see. Under the default value of `thinking.display`, a progress-update block arrives with empty text. A client that shows only `text` blocks therefore has little to display, and a long turn can look silent even though the model is writing notes. Chat interfaces, and other products where someone watches the work live, are affected most.

To show a summary of each note, render every `thinking` block that contains text. How the text gets there depends on the thinking type.

**Adaptive thinking.** Set the `display` field of `thinking` to `"updates"` and send the beta `thinking-display-updates-2026-08-18` in the `anthropic-beta` header. The field is spelled `display_` in the Ruby SDK and `Display` in the C# and Go SDKs.

**No up-front thinking.** This is the lowest thinking setting on Claude Sonnet 5.5, requested as follows:

```text
thinking: {"type": "between_tools"}
```

Here the progress-update blocks already contain their summaries, so no display setting is needed. Adding one is an error: with `between_tools`, any field of `thinking` other than `type` makes the request fail with a 400.